**Q: For debugging, I want to log everything Claude sends back in Go, both prose and tool requests, then decode the tool arguments. Suggestions?**

A response in the Anthropic Go SDK can mix `anthropic.TextBlock` and `anthropic.ToolUseBlock` content, so a type switch separates them. For logging a tool call, combine `block.Name` with `json.Marshal(block.Input)`:

```go
for _, block := range message.Content {
	switch block := block.AsAny().(type) {
	case anthropic.TextBlock:
		println(block.Text)
	case anthropic.ToolUseBlock:
		inputJSON, _ := json.Marshal(block.Input)
		println(block.Name + ": " + string(inputJSON))
	}
}
```

To decode arguments, take the tool use block (named `variant` below) and unmarshal its raw input JSON into a struct:

```go
var input struct {
	Location string `json:"location"`
}
err := json.Unmarshal([]byte(variant.JSON.Input.Raw()), &input)
```

Check `err` before using `input.Location`.